**Q: Is there a ready-made layout in Anthropic's Data Analyst plugin for writing up one area of our data, like revenue?**

Yes. The data-context-extractor skill in the Data Analyst plugin includes a Domain Reference File Template for this job. It lives in the GitHub repository anthropics/knowledge-work-plugins at `data/skills/data-context-extractor/references/domain-template.md`. The template is meant for creating reference files about specific data domains, with revenue, users and marketing given as examples. A file built from it opens with the heading `# [DOMAIN_NAME] Tables` and a line saying that the document contains that domain's tables, metrics and query patterns.